**Comparing the two subskills of the Prior Authorization Review Skill**

Anthropic's Claude for Healthcare plugin includes the Prior Authorization Review Skill, which splits a payer's prior authorization (PA) review into two subskills. The first produces a recommendation. The second turns a human's decision into a final record and a notice to the provider.

| | Subskill 1: Intake & Assessment | Subskill 2: Decision & Notification |
|---|---|---|
| Starts from | PA request details: member, service, provider, clinical documentation | The assessment loaded from Subskill 1 |
| Main work | Extracts structured clinical data, maps clinical evidence to policy criteria, assesses medical necessity | Presents the recommendation for human review, creates the provider notification letter, documents a complete audit trail |
| Result | An APPROVE or PEND recommendation | An authorization number if approved, or documentation requests if pended |
| Human decision point | The professional reviews the recommendation before the decision phase | The professional explicitly confirms, rejects, or overrides the recommendation |

Both subskills involve the payer's professional, but the second demands an explicit act. In Decision & Notification, no decision is finalized without human action, so the output of Intake & Assessment remains a recommendation until the professional acts on it.

Decision & Notification leaves two files behind. `waypoints/decision.json` is the final decision record, and `outputs/notification_letter.txt` is the notification addressed to the provider.